**I'm starting my first app on Claude. Is writing a really good prompt all I need for it to be reliable?**

A good prompt is the beginning, but reliable AI applications built with Claude depend on two practices that work together. The first is prompt engineering, which gives you techniques for writing better prompts. The second is prompt evaluation, which measures how well those prompts actually work.

Each answers a different question. Prompt engineering addresses how you should write the prompt, and prompt evaluation addresses whether the prompt you wrote performs well when tested. If you only do the first, you have a carefully written prompt and no measurement of its results, so plan to learn and use both.